After two companies merged, Dmitri inherited a mixed set of tools. One side kept files in Box and SharePoint, the other in Notion and Google Drive, and the designers worked in Figma. He wants to know whether an automated search for brand materials could reach all of these places.

The `discover-brand` skill in the Brand Voice plugin, listed in the Claude marketplace, orchestrates autonomous discovery of brand materials across enterprise platforms. Its description names nine of them: Notion, Confluence, Google Drive, Box, SharePoint, Figma, Gong, Granola and Slack. All five of Dmitri's tools appear on that list. The plugin also offers a command with the same name, `/discover-brand`, which searches connected platforms for brand materials and produces a discovery report.